**Q: Is there a way to give a deployed agent a goal plus grading criteria, instead of just chatting at it?**

Yes, with a `user.define_outcome` event. In the Claude API's Managed Agents beta, you can place one in the `initial_events` of `POST /v1/deployments` to define an outcome that the agent works toward. The agent begins work as soon as it receives the event. The `description` field is the task specification, meaning what the agent should produce, and the `rubric` field says how to grade the outcome.

```json
{
  "type": "user.define_outcome",
  "description": "A one-page summary of the test results.",
  "rubric": { "type": "text", "content": "Lists every failing test by name." }
}
```